The `compact_20260112` edit belongs on every request of a Claude message thread (an append-only conversation) that uses threshold compaction, beginning with the create request. Two beta headers accompany it each time: `message-threads-2026-08-12` and `compact-2026-01-12`. These are fixed fields, so they must stay the same from request to request, and that includes the edit's `trigger`, the input-token threshold. While input stays below the trigger, the thread works as usual.